**The unset-`prefix_mismatch_behavior` 400 on Amazon Bedrock and Vertex**

An unset `prefix_mismatch_behavior` leaves the history-editing 400 merely possible on Claude Fable 5.1 and Claude Opus 5.5, and on Claude Mythos 5.1 on Amazon Bedrock. This 400 rejects a thinking block after the system prompt, tools or earlier messages changed. On Bedrock and Vertex, the possible error applies to accounts and projects whose first use of Claude there came on or after August 31, 2026. Those that started earlier might or might not receive it. Age gives no exemption, and every account faces the same repair work.